A mod in Claude Code is a plugin that runs code inside Claude Code itself, and it is not sandboxed. Once an organization allows a mod, it acts as the user, with that person's access to files, processes, and the network. Permission rules, hooks in settings files, network policy, plugin install restrictions, trust prompts, and safe mode each limit mods in some specific way, but none of them confines a mod's code to a sandbox.